Default settings for audio, video and share should be applied before an Electron app joins a Zoom meeting, provided that applying them at that point is supported. The timing matters to the instruction: the defaults go in first and the join follows. This guidance is the third and last operational check of the Join Meeting Pattern, an Electron Meeting SDK example from the partner-built Zoom plugin for Claude in the anthropics/knowledge-work-plugins repository.